# Troubleshooting: plugin names are missing from Claude Code OpenTelemetry events

**Applies to:** organizations that export Claude Code's OpenTelemetry events to their own backend.

**Symptoms**

- Many plugin loaded events show `third-party` in both `plugin.name` and `marketplace.name`, even for a plugin you know came from the community marketplace.
- Some plugin installed events have no name fields at all.
- Plugins from the official tier appear with their names.

**Cause**

This is default behavior, and no data was lost in your pipeline. A marketplace is the catalog a plugin is installed from, and marketplaces fall into three tiers: official, community and third-party. The tier determines which plugin names Claude Code writes into these records.

The two events treat non-official plugins differently:

- The **plugin loaded event** passes official-tier plugin and marketplace names through unchanged. For the community tier and the third-party tier it substitutes the literal string `third-party` in `plugin.name` and `marketplace.name`.
- The **plugin installed event** doesn't use that placeholder. For a non-official plugin it leaves the name fields out.

So a search for `third-party` finds masked loads but misses the matching installs, and a value of `third-party` in a loaded event doesn't prove that the plugin belongs to the third-party tier, since community plugins get the same string.

**Fix**

Set the following for Claude Code:

```text
OTEL_LOG_TOOL_DETAILS=1
```

With it set, the names of community and third-party plugins become visible in both events: the loaded event stops replacing them with `third-party`, and the installed event stops omitting them.